**Investigating cache behavior without a beta**

A developer on a customer-support bot suspects that the cache is not helping her repeated requests to Claude. She has been comparing request logs by eye, and her team's rule is to avoid beta features in its production PHP code.

Cache diagnostics fit that rule. Version 0.52.0 of the Anthropic PHP SDK, released on 2026-09-28, made cache diagnostics generally available through a field named `diagnostics`. The field exists on both sides of a call: on `MessageCreateParams`, the parameters for creating a message, and on `Message`, the object that comes back. After moving to 0.52.0 or later, she can supply `diagnostics` in the request and read `diagnostics` from the response.

The same release added a new thinking type, `between_tools`, so PHP code that branches on the type of a thinking configuration has one more value to handle.